A developer helping her uncle's landscaping company wants to know where the wording of replies to new customers is decided, and how the overnight summary of inquiries is laid out. Her uncle uses Anthropic's Small Business plugin for Claude, published in the `anthropics/knowledge-work-plugins` GitHub repository.

The file she needs belongs to the plugin's speed-to-lead skill, which handles inbound leads:

```
small-business/skills/speed-to-lead/reference/response_patterns.md
```

It does two jobs. First, it sets a reply structure for each bucket that an inquiry is sorted into: Qualified, Hot, Unclear and Out of scope. Each bucket comes with a worked example of a reply. Second, it defines the digest, the sorted report that the owner reads after a scheduled run. The file also lists rules that apply to every reply, such as staying under 100 words.